Reading compliance data usually leaves a trace, though not always. Most Compliance API calls add a `compliance_api_accessed` activity to the Activity Feed, and a SIEM (security information and event management) pipeline that ingests these next to other activity types gains a record of who ran queries and at what time. Certain calls produce nothing in the feed even when successful, so a stretch with no such activities is no evidence that the data went unqueried.